**The `toolrunner` package and `BetaToolRunner`**

`BetaToolRunner`, provided by the Anthropic Go SDK via its `toolrunner` package, drives tool use loops with the Claude API automatically. The developer supplies tools and a request, and the runner handles the conversation loop. It is a beta feature and is recommended over the manual loop. A manual loop still has its uses: when a tool call needs a person's approval first, or when custom logging or conditional execution is required.

```go
import "github.com/anthropics/anthropic-sdk-go/v2/toolrunner"
```